Authenticating to a self-hosted Claude Managed Agents server with single sign-on takes a terminal pointed at that server, with `ANTHROPIC_API_KEY` unset and `ANTHROPIC_AUTH_TOKEN` holding the token. To obtain the token, run the terminal login command against the server's `https://` address, or against a port forward to `127.0.0.1`. The token is printed when you add the flag `-print-env`.